**Q: The JSON on my Claude Code Review check run says `"normal":2`. That sounds harmless, so I can ignore it and only look for something like "important", right?**

No, `normal` is the key that matters most. In the severity line, the HTML comment at the top of the `Claude Code Review` check run's Details text, `normal` counts Important findings, meaning bugs that should be fixed before merging:

```text
<!-- code-review-severity: {"nit":1,"normal":2,"pre_existing":0} -->
```

This example reports two Important findings. Whenever `normal` is above zero, Claude found at least one bug worth fixing before merge, so a CI job that gates merges should fail. The other two keys are `nit`, which counts minor issues worth fixing, and `pre_existing`, which counts bugs that were in the codebase before the pull request.